**Q: BILL integration for Claude: how many tools, and how are they organized?**

There are ten tools, and a name prefix sorts them into three groups. Six begin with `payables_`, two begin with `receivables_`, and two begin with `spend_`. The prefixes match the three areas that BILL's Claude marketplace listing says the connection makes visible: a company's payables, receivables and spend. Payables is the largest group, with tools such as `payables_list_bills` and `payables_get_payment`. An example from the receivables group is `receivables_get_invoice`, and one from the spend group is `spend_list_budgets`.